The chief executive of a property management firm wants the company's AI policy to reassure tenants with a promise that a person checks everything AI produces. Her in-house counsel worries about what happens when operations automates something.

The policy-monitor skill of the AI Governance plugin (`ai-governance-legal`, in the anthropics/claude-for-legal repository) drafts suggested AI policy language, and one of its quality standards covers this case. It tells Claude: "Don't draft commitments the team can't keep". Its example is the statement "we always have a human review AI outputs", which is broken the moment one automated workflow ships. Elsewhere the skill classes a policy commitment contradicted by an approved practice as a REQUIRED update, since leaving it unchanged creates a material misrepresentation. Counsel can describe a planned practice to `/ai-governance-legal:policy-monitor`, whose human oversight check compares the policy statement with what is actually in place.